Sofia's runner pods still start as root, and she wants them unprivileged before moving them behind Claude Code's self-hosted Agent Proxy (public beta), which requires a non-root runner.

In the runner's Dockerfile, she adds these lines after the ones that install the proxy's CA certificates and before `ENTRYPOINT`, and she doesn't install `sudo`:

```dockerfile
RUN useradd --create-home --uid 1000 --user-group claude \
 && install -d -o claude -g claude /workspace
USER 1000:1000
```

The Kubernetes pod template, or the Job that her `spawn-runner` hook creates, gets these settings:

```yaml
spec:
  automountServiceAccountToken: false
  securityContext:
    runAsNonRoot: true
    runAsUser: 1000
    runAsGroup: 1000
    fsGroup: 1000
    seccompProfile:
      type: RuntimeDefault
  containers:
    - name: runner
      securityContext:
        allowPrivilegeEscalation: false
        capabilities:
          drop: ["ALL"]
```

For a Job, she also sets `backoffLimit: 0` and `restartPolicy: Never`. These stop Kubernetes from starting a runner again with the same secret.